Which models does a workspace's rate limit cover? The Claude API's beta List Workspace Rate Limits endpoint answers that for entries whose `group.type` is `"model_group"`, by giving model names together with their aliases. The names reflect what that workspace can access, so the list from one workspace may not match another's. Entries of any other group type carry `null` instead. The field to read is `models`.